**Q: I'm new to the product-legal plugin. Why does its launch review use several different citation labels? Wouldn't it be simpler to mark everything "verify"?**

The launch-review skill in Anthropic's claude-for-legal repository rejects a single blanket "verify" tag on purpose. It tells Claude to tag every citation in a review with where it came from, and to sort citations drawn from model knowledge into three tiers: `[settled]`, `[verify]` and `[verify-pinpoint]`. The skill's reasoning is that tiering surfaces the real verification work, because "a reader who verifies everything verifies nothing." It also instructs Claude never to strip or collapse the tags.